**Code review: caching in a Claude API support bot (Python)**

The bot answers many separate conversations that share one long block of instructions. The submitted code builds each request like this:

```python
system = f"Request {request_id}\n\n{prompt}"
request = {"system": system, "messages": history, "cache_control": {"type": "ephemeral"}}
```

**The switch itself is right.** A single top-level `"cache_control": {"type": "ephemeral"}` turns on automatic prompt caching, which lets later calls skip reprocessing the prefix, the repeated start of the prompt. Please log `usage.cache_read_input_tokens` from each response, since that field shows whether a later call read the cache.

**The request ID defeats it.** Caching saves work only while the prefix is identical. An ID or timestamp at the top of the system prompt produces a new prefix every time, so no request matches what was stored.

**Removing the ID is not enough.** Automatic caching places its cache breakpoint, the marker for how much to cache, on the last block of the request. These conversations have only the static instructions in common, so the breakpoint has to be set explicitly where those instructions end. Anything that varies belongs after it, in the newest user turn:

```python
system = [{"type": "text", "text": prompt, "cache_control": {"type": "ephemeral"}}]
history.append({"role": "user", "content": f"Request {request_id}\n\n{turn}"})
```

**History is rewritten elsewhere in the change.** The patch also contains this line:

```python
history[0] = {"role": "user", "content": corrected_text}
```

Altering an earlier turn restarts the cache from that turn onward. On recent models that support preserved thinking, the API may also reject the request. Treat `messages` as append-only, and if new instructions are needed partway through, add them at the end as a mid-conversation system message.